**`ModelListParams` and `ModelRetrieveParams`: `betas` removed**

`ModelListParams` and `ModelRetrieveParams` describe the inputs of the non-beta Models methods in the Claude SDKs. For API version `2026-10-21`, the following types no longer contain `betas`:

- Python: `anthropic.types.ModelListParams`
- TypeScript: `Anthropic.ModelRetrieveParams`, `Anthropic.ModelListParams`
- PHP: `Anthropic\Models\ModelRetrieveParams`, `Anthropic\Models\ModelListParams`
- Ruby: `Anthropic::ModelRetrieveParams`, `Anthropic::ModelListParams`

Requests that need beta headers go through the beta Models methods, reached as `client.beta.models` or, in PHP, `$client->beta->models`.